The `build-mcpb` security reference, `local-security.md` in Anthropic's `mcp-server-dev` plugin, tells developers of local MCP servers that **tool inputs are untrusted**. The rule holds even though the inputs come from an AI that the user trusts. Its example is prompt injection: a prompt-injected web page can make Claude call a server's `delete_file` tool with a path the developer did not intend. The danger arises from a combination of two things: Claude drives the server, and an MCPB server runs with the user's full privileges.